The workflow improvement planner, a Claude Academy use case for nonprofits using Claude.ai, runs in three stages. First, the user asks Claude to create an artifact, in this case a fill-in planning template that asks questions about a process. Second, the user works through that template thoughtfully to capture the workflow challenge. Third, the completed template goes back to Claude, which designs a solution suited to the organization's needs and constraints.